In a university physics lab, the simulation software lives on workstations attached to custom measuring instruments. A research engineer wants a Claude agent to do its work on those machines rather than in a cloud container.

Claude Managed Agents supports this through self-hosted sandboxes. The setup uses a config whose type is `self_hosted`:

```
config: {type: self_hosted}
```

It also uses `ANTHROPIC_ENVIRONMENT_KEY`.

Hosting the sandbox shifts responsibility to the lab. With a self-hosted sandbox, the customer owns four things: hardening (locking down the machine), egress (outbound network traffic), key custody (keeping keys safe) and trust boundaries. The engineer should assign each of these to someone before the agent runs. Claude Managed Agents has separate security documentation for self-hosted sandboxes that distinguishes what the customer owns from what Anthropic cannot do.